**Claude told me "OK, I will remind you" about my appointment. So it can already set reminders, right?**

No, that reply alone doesn't set anything. Claude Academy's Claude with Amazon Bedrock course lists three limitations that Claude has with time-based tasks, without tying them to one model version. Claude might know the current date but not the exact time. It doesn't always handle time-based addition well, especially when looking many days into the future. And it has no built-in way to set a reminder.

A request like "Set a reminder for my doctor's appointment. It's a week from Thursday." touches all three gaps. The fix is to create custom tools, meaning functions you write that Claude can ask to have run, with each tool handling one of these specific tasks.